**`--tool-args-json` and `--format json` for MCP App results**

In the MCP Inspector CLI, `--tool-args-json` supplies a tool's arguments as a JSON string and `--format json` requests the output as JSON. Combined with `--method tools/call` and `--tool-name`, they return the full result payload of an MCP App tool (a tool that carries a UI widget), and no browser is involved.

```bash
mcp-inspector --cli --transport http --server-url https://example.com/mcp \
  --method tools/call --tool-name <tool> --tool-args-json '{"zip":"10001"}' --format json
```